Setting up a customer-owned Google Cloud Storage bucket for Sealed Safety Data requires both program access and the right person. Access to Enterprise Frontier Safeguards (EFS, in beta) is visible on Claude Platform as a **Configure** button on the Claude Console's Programs page. Getting the setup file and connecting the bucket falls to an Organization Admin. For Claude Models on Google Cloud (Anthropic managed), pick the Google Cloud project whose organization will use the bucket, and find someone who holds `roles/claude.admin` on it.